**We run `axt-verify` against our Anthropic transparency log. Do I have to make it download the new ML-DSA-65 key from the API?**

You don't need to do anything. `axt-verify`, the tool for verifying the Access Transparency log (beta, read through the Claude Compliance API), checks the signatures made by the keys built into the release you run. It never reads a key from the API, and every release ships with its own keys. So when checkpoints, the log's signed statements, start carrying an ML-DSA-65 signature next to the ECDSA one on February 5, 2027, no change is required on your side. Replacement of the ECDSA key is a different event: that one calls for an `axt-verify` upgrade on the switch date.